**Features that an MCP-served skill can't use**

Serving a skill to Claude Code from a Model Context Protocol (MCP) server means giving up some features that are open to skills packaged in a plugin. A publisher deciding between the two routes should check whether the skill relies on any of them, because it would work as a plugin skill but not as an MCP skill. Two such features are the `allowed-tools` field and `!` commands.